**Q: A colleague of mine also has a personal Claude plan and belongs to another company's organization. If I sign him out through our org's API, that only touches our org, doesn't it?**

It reaches further than your organization. The Sign Out User endpoint in the Claude platform's beta organization Users API ends the member's sign-in sessions and removes their trusted devices wherever they use Claude, and that includes other organizations and individual plans:

```
POST /v1/organizations/users/{user_id}/sign_out
```

Your colleague's sessions on his personal plan and in the other organization would end too, and his trusted devices there would be removed. He stays a member of your organization, since signing out does not remove him from it.